An organization requiring approval before Claude's self-written mods load in Claude Code should know the gaps. Mods written into a `--plugin-dir`, another hot-reload folder or the installed-plugins store get no question, and what Claude runs through Bash is not covered. Because `$.ui.ask` carries the question, a host or a person's loaded mod may reply. Anything running as the person can write the file under the plugins directory holding the yes, Claude's Bash and Write tools included (in bypass, and auto while its classifier runs). Mods load unasked when `sec-default`'s module fails to load. Its README lists these limits for `forceHotReloadPrompt`.